Tool search fits Claude requests that carry many tool definitions. Anthropic measured a 45% saving with 500 definitions attached, and a 20% saving from deferring the toolset of a GitHub MCP server. Latency was neutral. For tools that the task never needs, there is no quality cost, and measured accuracy with tool search fell in the same range as accuracy without it.